**Keeping large skills from slowing the bootstrap response**

Everything embedded in a bootstrap response has to arrive within the 10 seconds that the Claude Office add-ins allow for the bootstrap call, so a big admin-provisioned skill written directly into the response eats into that time. Moving the skill to a hosted file avoids this: the add-in fetches such files once the call is over, and skips any skill it doesn't keep. In Claude for M365 on third-party platforms, that means giving the `skills` entry a `url` in place of inline `content`.